The `Agent` tool has a special case for hooks in Claude Desktop on 3P. Hooks run at set points in a session, and a `PostToolUse` hook is the kind used to check a tool's output. In tasks, a `PostToolUse` hook on the `Agent` tool gets the subagent's start, not its report. Administrators should check any output-inspecting hook against this case when they deploy it.